**Checklist: adopting a new framework when output must stay watermarked**

A team that swaps hand-written Claude API calls for a framework or client library hands over part of the work of building each request. If the team relies on Anthropic's text watermark, which supported Claude models carry in the text they generate, these steps belong in the migration.

1. **Confirm coverage.** The support article [How Claude marks AI-generated content](https://support.claude.com/en/articles/16266773-how-claude-marks-ai-generated-content) names the models and platforms that the watermark covers. Background reading is Anthropic's post [How Claude's text watermark works](https://www.anthropic.com/news/claude-text-watermark).
2. **Note the model.** The remaining steps apply to Claude Opus 4.6, Claude Sonnet 4.6, Claude Opus 4.5, Claude Sonnet 4.5, Claude Haiku 4.5 and Claude Opus 3.
3. **Clear the application code.** Delete the sampling parameters `temperature`, `top_p` and `top_k` from every call. On these models, a non-default value for any of them means that the watermark might be missing from the output.
4. **Read the framework's settings.** A framework or library might supply those parameters itself, so clean application code does not prove that the request is clean.
5. **Inspect the request body that is sent.** Look for the three parameter names in the outgoing body as well as in the configuration. Both checks are needed.
6. **Remove what turns up.** Whichever of the three the framework sets should be taken out. If the body shows only `top_p`, for example, `top_p` still has to go.